`cma-server-values.yaml` is the file passed with `-f` when you deploy the server chart during a Kubernetes restore of self-hosted Claude Managed Agents. At this point the server chart is the only chart that you deploy. Run the command from the top directory of the old release's archive:

```bash
helm upgrade cma-server kubernetes/server/chart --namespace cma-server -f cma-server-values.yaml --wait
```

Autoscaling is an exception. The usual `helm upgrade` doesn't start stopped servers in an autoscaled deployment, so those require the two steps for autoscaled servers.